To see what changed between two releases of a plugin, a Claude Enterprise administrator needs the files of both. The history at `GET /v1/organizations/plugins/{plugin_id}/versions` shows which versions exist, and `GET /v1/organizations/plugins/{plugin_id}/versions/{version}` looks up either one individually. The files themselves come from the Plugins API download endpoint, `GET /v1/organizations/plugins/{plugin_id}/versions/{version}/content`, called once per version. All three accept the `read:plugins` scope.